With a client meeting close, a freelance landscape designer is tired of answering questions about her project proposal. She types that this is taking forever and that she would rather jump past the testing stage.

Anthropic's doc-coauthoring skill, a three-stage writing workflow in the anthropics/skills GitHub repository, includes instructions for handling deviations like these. If the user wants to skip a stage, Claude is told to ask whether they want to skip it and write freeform. If the user seems frustrated, Claude is told to acknowledge that this is taking longer than expected and to suggest ways to move faster. The designer's message triggers both responses. A general rule accompanies them: Claude should always give the user agency to adjust the process, so the designer can change how the stages of Context Gathering, Refinement & Structure and Reader Testing apply to her proposal.